A finance lead at a nonprofit is tired of spending reviews that arrive as one long paragraph, use words like "significant" in place of figures, and never say what to do. While writing a prompt for an agent of his own, he looks for wording that prevents this.

One example is the closing instruction of `budget-impact`, a custom slash command in the chief of staff agent of the Claude Agent SDK recipes in anthropics/claude-cookbooks. The command analyzes the financial impact of a decision, and it ends with this line:

```
Format the response with clear sections and specific numbers. Include a final recommendation.
```

The line gives Claude three requirements, and each matches one of his complaints. Clear sections replace the long paragraph, specific numbers replace vague adjectives, and the final recommendation states what to do about the decision.